**Handling `BetaTargetStoreHeldErrorObject`**

`BetaTargetStoreHeldErrorObject`, the 409 `conflict_error` of the Claude API's beta Dreams feature, means that another dream (an asynchronous memory-reorganizing job) writing into the same memory store hasn't fully stopped. Its `message` gives the other dream's ID when the server can identify it. If that dream has already reached `completed`, `failed`, or `canceled`, the caller should retry after a short wait. Otherwise, the caller waits for it to end or cancels it, then retries.